**Classification in the grant-rfp-writer organization profile**

Classification is one part of the organization profile, the record of an applicant that the grant-rfp-writer skill in Anthropic's Small Business plugin builds once and reuses. It records NAICS codes for contracting, the NTEE code for nonprofits, and the size standard against the relevant NAICS code. It also lists any set-aside certifications the organization holds: 8(a), HUBZone, WOSB or EDWOSB, SDVOSB, minority-owned, and state and local equivalents.